**Q: Which P&L numbers does month-end-prep use, and how is the margin worked out?**

The month-end-prep skill in Anthropic's small-business plugin (anthropics/knowledge-work-plugins) uses five fields from the QuickBooks Profit and Loss report in its later steps:

- `TotalRevenue` is top-line revenue.
- `GrossProfit` is revenue minus COGS (cost of goods sold).
- `GrossProfitMargin` is computed as GrossProfit / TotalRevenue.
- `NetIncome` is the bottom line.
- `TotalExpenses` is the operating expenses subtotal.

The margin is the one that the skill's QuickBooks reference says to compute, by dividing gross profit by total revenue. With `TotalRevenue` at 50,000 and `GrossProfit` at 20,000, for example, `GrossProfitMargin` comes to 0.4, or 40%.